**Q: Federation rule created. How do I point the MCP tunnel Helm chart at it?**

Set two keys in `values.yaml`. For programmatic access, where the chart's setup component authenticates through Workload Identity Federation, the Anthropic Helm chart for MCP tunnels (research preview on Claude Platform) needs the rule's ID in `api.wif.federationRuleId` and your organization ID in `api.wif.organizationId`:

```yaml
api:
  wif:
    federationRuleId: "fdrl_..."
    organizationId: "00000000-0000-0000-0000-000000000000"
```

Replace both placeholders with your own values. The rule ID begins with `fdrl_`, and the organization ID is a UUID.